**Q: I assumed I'd just hand the Anthropic API a string of text and get a string back. Why does everyone keep talking about "messages" and "user" and "assistant"?**

Text in the Anthropic API is wrapped in messages rather than passed around bare. On the way in, the input text is placed inside a "user" message, and that message is then placed in a list of messages. The list is one of the fields that every request must include. On the way out, the text that Claude generated comes back in an "assistant" message. If someone types "What is quantum computing?", your server puts that question in a "user" message, adds it to the messages list, sends the request, and reads Claude's answer from the "assistant" message.